**Q: Honestly, confirming every single Slack message from the gap tracker feels heavy. Why did they design it that way?**

The gap-surfacer skill, part of the regulatory-legal plugin in Anthropic's claude-for-legal repository, states its reasoning outright. It calls auto-sending without confirmation "the most irreversible action in this plugin." Two things make it so in the skill's account. The content being sent is material that the plugin's own footer says may be wrong, and the people receiving it have no way to check it. The skill concludes, "That combination does not get to skip review."

This is why Claude is told to preview each Slack message, show who will receive it, and wait for an explicit yes, with no exceptions for cadences, batches or repeats.